Marta maintains a monorepo and wants a chat message every time a build command that Claude runs goes wrong. So far she has been scrolling back through transcripts at the end of the day to find the errors.

Claude Code has a hook event for this moment, `PostToolUseFailure`. A hook is a user-defined handler, such as a shell command or an HTTP endpoint, that Claude Code runs automatically at a point in its lifecycle. `PostToolUseFailure` runs when a tool that had already started executing fails. That covers two cases: the tool threw an error, or an MCP tool returned an error result.

Marta can attach her notification script to this event. The same event suits writing failures to a log, or handing Claude corrective feedback about what broke. Calls that were rejected before they began executing do not trigger it.